INC-2006, a fictional test-fixture thread in the `anthropics/oncall-kit` GitHub repository, traces a CI failure alert to a test hermeticity bug. The responder records the cause in one line: "root cause: hermeticity bug: test read wall-clock, green local red CI." In other words, the test depended on the wall-clock time, so it passed when run locally and failed when run in CI. The thread's fix is "routed to test owner", sending the problem to the person responsible for that test.